"Signed in as a different account" is a page that the browser may show during organization setup for Claude Platform on AWS. It appears after you follow the setup link that was emailed to the organization owner's address. Click **Log out and continue** on that page. Doing so reauthenticates you with the email address that you entered during setup, and you can then complete the organization details form.